A support engineer at a property-management company is testing virtual apartment tours. Joining seems to get partway, then the screen turns black, and the browser console shows this message:

```
Cannot read properties of undefined (reading 'toString')
```

The tours run on Zoom Meeting SDK Web Client View, the full-page Zoom interface that an app enters by calling `ZoomMtg.join()`. The zoom-meeting-sdk-web-client-view skill in the partner-built Zoom plugin covers this combination of symptoms under join payload sanitization. When `ZoomMtg.join()` succeeds partially, the screen turns black, and the console shows errors like this one, the fix is to sanitize the optional fields before calling join.

The payload is the object of options passed to `join()`. The engineer inspects it for optional keys such as `userEmail`, `tk` and `zak` that hold `undefined`, and changes the code so that those keys are attached only when they are non-empty strings.